**Q: Any examples of single UI components I could build a design playground around?**

The design-playground template of the playground skill (Playground plugin, anthropics/claude-plugins-official) lists example topics, and three of them deal with one component each. A button style explorer covers radius, padding, weight and hover/active states. A card component playground covers shadow depth, radius, content layout and image. A modal/dialog playground covers width, overlay opacity, entry animation and corner radius. Each would be built as a playground, meaning a self-contained HTML file in which the user changes those properties with controls, sees a live preview and copies out a prompt describing the result.